Once the `anthropic` Python SDK 1.x is installed, the type checker at a car-parts marketplace reports an unknown parameter in three places: a beta call that extracts listing details, a beta token count run beforehand, and the nightly bulk job. All three hand over the JSON shape of the reply.

The parameter is `output_format`, and 1.x has removed it from `beta.messages.create()`, from `beta.messages.count_tokens()` and from batch request params. The beta token counter only ever took the dict form, so nothing of it remains there. Each place now receives the schema through `output_config`:

```python
fmt = {"format": {"type": "json_schema", "schema": Part.model_json_schema()}}

client.beta.messages.create(..., output_config=fmt)
client.beta.messages.count_tokens(..., output_config=fmt)
```

`Part` is the marketplace's Pydantic model. In a batch request, the same dict goes under an `"output_config"` key in `params`. `output_format` survives only for types, on `parse()`, `stream()`, `tool_runner()` and the non-beta `messages.count_tokens()`.